A recipe-sharing app's engineers plan to keep two copies of their test tool's definition, a blocking one and a background one, so that long runs stop holding up Claude's other tool results.

One copy is enough. Async tools on the Claude Messages API leave the definition untouched, as the slow `run_tests` tool in the documented example shows:

```json
{
  "name": "run_tests",
  "description": "Run the test suite of one package. A run takes minutes.",
  "input_schema": { "type": "object", "properties": { "package": { "type": "string" } }, "required": ["package"] }
}
```

It has a `name`, a `description` and an object schema whose string property `package` is required. None of these fields marks it as async. A call becomes async through the application's answer, a first `tool_result` with `status: "running"`. The request must also declare the wait tool, `{ "type": "wait_20261101", "name": "wait" }`, and use Claude Opus 4.8 or a newer model.